Helena runs IT for a university research lab and restricts where staff may get Claude Code plugins. After she adds a pattern for the lab's Git host, that host isn't admitted as a plugin source, although the other approved sources still are.

Her restriction is `strictKnownMarketplaces`, the allowlist of marketplace sources in Claude Code's managed settings (policy deployed to every developer's machine). In Claude Code v2.1.277 or later, an individual entry that is invalid or can't be enforced, such as a `hostPattern` regex that doesn't compile, is stripped, and the valid subset is enforced. If the whole value were invalid, Claude Code would enforce an empty allowlist and admit no marketplace source until the fix.

Machines on earlier versions drop the whole key when its value or any entry is invalid, so Helena checks versions too. She corrects the regex and redeploys the policy.